A correct OAuth setup for an MCP server behind a Claude Enterprise MCP tunnel ends with the connector showing as connected in claude.ai. Sometimes it doesn't, even though the member was on a device that reaches the authorization endpoint (the sign-in URL), signed in, and approved access. Take note of what happened during the attempt, then look up that symptom in the sign-in troubleshooting entries for MCP tunnels.